**How to ask many questions about one long document with a Message Batch and prompt caching (Python)**

Prompt caching works inside the Message Batches API, which runs Claude requests asynchronously. It suits a job where one large document is shared and the questions vary.

First, build the system prompt once as a list of text blocks. Put `"cache_control": {"type": "ephemeral"}` on the block that holds the large document, which marks it for caching. Next, create one `Request` per question, wrapping the parameters in `MessageCreateParamsNonStreaming`. The two types come from different modules, as the imports show.

```python
import anthropic
from anthropic.types.message_create_params import MessageCreateParamsNonStreaming
from anthropic.types.messages.batch_create_params import Request

client = anthropic.Anthropic()

shared_system = [
    {"type": "text", "text": "You are a literary analyst."},
    {
        "type": "text",
        "text": large_document_text,
        "cache_control": {"type": "ephemeral"}
    }
]

message_batch = client.messages.batches.create(
    requests=[
        Request(
            custom_id=f"analysis-{i}",
            params=MessageCreateParamsNonStreaming(
                model="claude-opus-5-6",
                max_tokens=16000,
                system=shared_system,
                messages=[{"role": "user", "content": question}]
            )
        )
        for i, question in enumerate(questions)
    ]
)
```

Here `large_document_text` is the document as a string and `questions` is the list of prompts. Because each request receives `system=shared_system`, the system prompt is identical throughout the batch and the user message is the part of the prompt that changes.

The `enumerate` call supplies the index for each `custom_id`, the identifier that ties an output back to its input. Once the batch has ended, iterate `client.messages.batches.results(message_batch.id)`, keep entries whose `result.result.type` is `"succeeded"`, and store them in a dict under `result.custom_id`. The answer filed under `analysis-2` then belongs to `questions[2]`.